**Before and after: rewriting a prompt for `low` effort on Claude Opus 4.7**

A deployment tool asks Claude Opus 4.7 to draft a release summary while an engineer waits. To keep the wait short, the team sets the Messages API effort parameter, which controls how many tokens the model spends, to `low`.

**Before.** The prompt read "Summarize this release." The team also wanted upgrade steps and known issues but never said so. Claude Opus 4.7 follows effort levels more strictly than Claude Opus 4.6, particularly `low` and `medium`, and at lower levels it confines itself to the stated request.

**After.** Since `low` on this model works best for short, scoped tasks, a task with several sections needs an explicit checklist. The Python request also adds targeted guidance, because latency rules out a higher level.

```python
client = anthropic.Anthropic()

prompt = """Summarize this release. Include every section:
1. Changes
2. Upgrade steps
3. Known issues
This task involves multistep reasoning. Think carefully before responding."""

response = client.messages.create(
    model="claude-opus-4-7",
    max_tokens=4096,
    messages=[{"role": "user", "content": prompt}],
    output_config={"effort": "low"},
)
```

**Limits of the rewrite.** The guidance sentence is for cases where effort has to stay low. When Claude Opus 4.7 reasons shallowly about a complex problem and the wait can grow, raise effort instead of prompting around it.

**If tools are added later.** Effort shapes tool calls as well as the text around them. At `low`, expect Claude Opus 4.7 to tend toward fewer calls, operations merged into a single call, no preamble before acting, and a brief confirmation when it finishes.